**Q: Checking before I script this: with the QuickDesign CLI's video job commands, the job ID alone isn't enough and I have to name the provider as well, yes?**

Yes. In `@quickdesign/cli`, the commands that track generated videos take the provider name as an argument. The provider values for video generation are `sora2`, `kling`, `seedance` and `ugc`.

```text
quickdesign video status <provider> <jobId>
quickdesign video wait <provider> <jobId> [--timeout] [-o path]
quickdesign video history <provider> [--limit] [--status]
```

`status` is a one-shot check, and `history` lists the jobs for that provider. `wait` resumes polling on a job started earlier, with a default timeout of 30 minutes, and optionally downloads the result when you give it `-o`.